A software engineer supporting a corporate legal team is asked to have court filings and contract renewals watched on a schedule, behind the company's own workflow engine instead of on a lawyer's desktop.

Anthropic's Claude for Legal can be deployed through the Claude Managed Agents API, and the repository's `managed-agent-cookbooks/` directory holds the Claude Managed Agent cookbooks, one directory per scheduled agent:

```
managed-agent-cookbooks/
  diligence-grid/
  docket-watcher/
  launch-radar/
  reg-monitor/
  renewal-watcher/
```

The directory covers Managed Agent deployment with `agent.yaml`, leaf-worker subagents, steering-event examples and per-agent security notes. For this request the engineer starts from `docket-watcher` and `renewal-watcher`. The Managed Agents route uses the same system prompt and the same skills as the Claude Cowork and Claude Code plugins.